Okta's `/v1/token` endpoint is the first stop for a workload that uses Workload Identity Federation to reach the Claude API. After authenticating to Okta, the workload makes an OAuth 2.0 `client_credentials` request there and gets back a signed JSON Web Token (JWT). Its second stop is Anthropic, which accepts that JWT in exchange for a short-lived access token. Both legs need network connectivity: the workload must be able to call Okta's token endpoint and also reach `api.anthropic.com`.